**I've been maintaining a Zoom Virtual Agent embed on Android for a while, and we handle links with the `openURL` command. I assumed that's still the recommended way for new work. Is it?**

It isn't, according to the Zoom plugin's `virtual-agent/android` skill in Anthropic's knowledge-work-plugins repository. The skill calls `openURL` command handling legacy, and one of its hard guardrails says to treat it as a compatibility path only.

A second guardrail gives the preferred approach: DOM links (links in the web page itself) or `window.open` handling, plus explicit native routing. For new work, that means building link handling on DOM links or `window.open` and routing explicitly on the native side. Your existing `openURL` handling fits the skill's guidance only as a compatibility measure.